Jin, a student exploring the road trip planner quickstart in Anthropic's claude-quickstarts repository, notices that a second agent critiques the itineraries. He would like to talk to that critic directly from his browser and looks for a way to point the app at it.

The app offers none. The quickstart has a planner agent and a reviewer agent, and the reviewer's agent ID is never accepted. The session check, `ownedSession()` in `src/lib/client.ts`, requires a session to belong to the planner agent listed in `claude-lock.json`. The reviewer's threads live inside the planner's sessions and are not addressable from the browser. To see the reviewer at work, Jin follows the README's step 4, the multi-agent review, by asking the planner for a full itinerary.